To tell customers before a visit when to expect someone and which technician is coming, a home service company can have a reminder text sent with the arrival window and the technician. The schedule is read through Zapier from one of five tools (Jobber, Housecall Pro, ServiceTitan, ServiceM8 or Workiz), either as a one-time run or every evening. In the Claude marketplace plugin Zapier for Home Services, the component that does this is `appointment-reminders`.